Active modules and Risk posture are two groups in the practice profile of the corporate-legal plugin, from Anthropic's claude-for-legal repository, and both can be edited with `/corporate-legal:customize`. Active modules records which of M&A, Board & Secretary, Public Company and Entity Management are on; switching one on or off changes which skills prompt for setup. Risk posture takes one of three values, conservative, middle or aggressive, and it bears on diligence materiality and on disclosure schedule scope.